Deployment patterns, regulatory considerations and measurable outcomes are the three themes that Anthropic and Mesh-AI list for a set of insights taken from customer deployments across Europe. Those lessons form one part of a technical webinar on building production-ready AI agents with Claude. The webinar can be watched on demand and is called "Building with Claude in Europe: Agent Fundamentals."